Nobody has touched the ticket that a developer filed a week ago about the tests for a plotting-script generator on the Claude API. It says only that a few of the expected outputs seem out of date, and the test set has hundreds of rows.

The ticket is an eval audit finding, meaning a reported problem with the cases or scoring used to measure the product. Such a finding becomes actionable when it cites specific evidence: the file, the function, the case ID or the transcript line. The contrast looks like this:

- Actionable: "Case 14's expected answer looks stale - the library changed its default in v3"
- Not actionable: "some labels may be stale"

The first version tells the owner which case to open and what to verify. The developer goes back through his notes, finds the case IDs he had in mind, and lists each one with its reason.